**Q: What resolution does the Zoom plugin's raw screen-share sample ask for, and how does it know whether the subscription went through?**

It asks for 1080p. The raw-data example for the Zoom Video SDK on Windows, in the `anthropics/knowledge-work-plugins` repository, passes `ZoomVideoSDKResolution_1080P` to `subscribe` to request high quality for the screen share. The call returns a `ZoomVideoSDKErrors` value, which the app compares with `ZoomVideoSDKErrors_Success`:

```cpp
ZoomVideoSDKErrors ret = sharePipe->subscribe(
    ZoomVideoSDKResolution_1080P,  // Request high quality for screen share
    delegate
);

if (ret == ZoomVideoSDKErrors_Success) {
    shareDataDelegates_[pShareAction] = delegate;
} else {
    delete delegate;
}
```

`sharePipe` is the raw data pipe from `pShareAction->getSharePipe()`, `delegate` is the object that receives the frames, and `shareDataDelegates_` is the app's map of active subscriptions.